**Q: Comparing a portfolio with its market using the Yardi Matrix plugin for Claude. Exact tool names?**

These five market and portfolio tools appear in the Yardi Matrix plugin's Claude marketplace listing:

```
market_analysis
portfolio_market_comparison
best_demonstrated_practice
Portfolio_Performance_Benchmark_Comparison
Rent_Growth_Submarket_Comparison
```

Note the capitalization. The first three names are entirely lowercase, while `Portfolio_Performance_Benchmark_Comparison` and `Rent_Growth_Submarket_Comparison` capitalize each word. The listing provides no individual descriptions for them. Its overall description says that Yardi Matrix can benchmark portfolios against their markets, pull rent trends and occupancy metrics, and generate data-rich market intelligence reports for analysts, investors and asset managers.